An architecture firm uploaded company-wide drawing notes called `drawing-standards` for its project agent. A hospital project's GitHub repository has its own notes under that exact name, and the developer wonders which set will overwrite the other.

Neither set is hidden in Claude Managed Agents. The firm's upload is an attached skill, listed in the agent's `skills` array. The project's notes are a repository skill, found at `.claude/skills/drawing-standards/SKILL.md` when a session mounts the repository through a `github_repository` resource, which only cloud sandboxes support. When the names match, both skills are available, and each is announced to the agent with its own path.

The same rule covers two mounted repositories that each contain a `drawing-standards` skill. A matching name does not work as an override, so the developer should expect the agent to have both sets of notes on hand.